# How to Fetch a Project Tag Key with curl

These steps call the Get Project Tag Key endpoint of the Claude API, which returns one tag key that your organization defined in claude.ai. The Admin API for project tags is a beta for eligible Claude Enterprise organizations, so the steps work only for an organization with access to project tags.

1. **Prepare the credential.** The endpoint accepts an organization-level Admin API key with the `read:project_tags` scope. Put that key in the `ANTHROPIC_API_KEY` environment variable.

2. **Set the tag key's ID.** Store it in `PROJECT_TAG_KEY_ID`. The value fills the `project_tag_key_id` path parameter, a string that begins with `tkey_`.

3. **Send the request.**

```bash
curl https://api.anthropic.com/v1/organizations/apps/project_tag_keys/$PROJECT_TAG_KEY_ID \
    -H 'anthropic-version: 2026-10-21' \
    -H 'anthropic-beta: ce-project-tags-2026-10-09' \
    -H "Authorization: Bearer $ANTHROPIC_API_KEY"
```

The command sends three headers, and each has its own role:

- `anthropic-version` is an optional string. The command above sets it to `2026-10-21`.
- `anthropic-beta` is typed as an array of `AnthropicBeta` values. Every request to this endpoint has to include `ce-project-tags-2026-10-09` in it.
- `Authorization` passes the Admin API key as a Bearer token.

With curl you write the beta header yourself. The SDKs and the `ant` CLI add `anthropic-beta: ce-project-tags-2026-10-09` on your behalf, so this manual step applies to raw HTTP calls. Leaving the header off a curl request produces a `404`.

When the call succeeds, the body is a `BetaProjectTagKey` object describing the tag key you asked for.